While trimming a noisy rule file, Ingrid considers deleting every alert except the one about queued work. Her reasoning is that if Claude Code cloud sessions can't start on her servers, the backlog warning will tell her anyway.

That has a gap. Ingrid administers a Claude Code self-hosted environment (public beta, Team and Enterprise plans) with on-demand runners, which the orchestrator starts as sessions queue. `ClaudeOrchestratorSessionsWaiting` stops firing about 2 minutes after the last orchestrator in the namespace disconnects. She should keep the sample alert `ClaudeOrchestratorDisconnected` loaded beside it, since it reports an orchestrator that cannot reach the Anthropic control plane:

```yaml
groups:
  - name: claude-code-self-hosted-orchestrator
    rules:
      - alert: ClaudeOrchestratorDisconnected
        expr: claude_code_self_hosted_orchestrator_connected == 0
        for: 2m
        labels: {severity: critical}
```